**Confirming that a plugin's skills, connector and agents arrived on claude.ai**

Seeing an uploaded plugin listed on your claude.ai account doesn't show that each part works. Asking Claude in a chat which skills it has from plugins reveals whether the skills loaded. Agents are confirmed by starting a Cowork task, since chat ignores them except in the unified Claude experience, which combines chat and Cowork. A bundled remote MCP server works only after the person adds or connects it. That step happens on the plugin's own page, opened from your plugins page, in the area labeled **Connectors**.